Overnight jobs are Dmitri's responsibility, and he has two worries about letting an AI agent review code at 3 a.m. It might stall waiting for an approval that nobody is awake to give, or it might keep working and run up the bill.

The Claude Cookbook scheduled repository reviewer, a read-only agent written with the Claude Agent SDK for Python, addresses both with three options. It runs under `permission_mode="dontAsk"`, a permission mode that never prompts and denies anything not pre-approved, so the job can run with no one watching. It also sets `max_turns` and `max_budget_usd`, which bound the run by turn count and by dollar budget. Dmitri keeps all three settings when he adapts the recipe for his scheduler, and he gets a review agent that is unattended, bounded and limited to reading.